**Which token audience a Foundry gateway must accept**

If a gateway in front of Microsoft Foundry validates tokens, it has to accept the Azure Cognitive Services audience. Claude Desktop on 3P forwards whatever it would have presented to Foundry itself: with in-app sign-in, the individual user's Entra ID token for that audience, and otherwise the API key or the credential helper's output. This holds for any gateway or proxy configured through `inferenceFoundryBaseUrl`.